Bugs, security issues and violations of conventions are the problems that the Feature Dev plugin looks for when it reviews work on a feature, and the results arrive as confidence-scored findings. Within this Claude marketplace plugin, which deploys three specialized agents, the one responsible for catching those problems is code-reviewer.